A training coordinator at a logistics company is preparing a lunchtime session on being open about AI use. Tomás has sample disclosures from colleagues who work with Claude, but he wants to connect them to a broader idea and give people something to watch beforehand.

The disclosures he collected are AI diligence statements: transparent accounts of AI's role in a piece of work, joined to the author's commitment to own the final output. The practice relates to Diligence in the 4D framework for AI Fluency, which gives Tomás the concept to build his session around. For the pre-session viewing, Anthropic's course "AI Fluency: Framework and foundations" includes a video on the importance of diligence. Tomás can ask attendees to watch that video first and then use the session to review the sample statements together.